One key covering the parent organization of a Claude Enterprise tenant can return organizations, users, roles, and groups from linked Claude Console organizations and linked claude.ai organizations alike. The Compliance API endpoints with that tenant-wide reach are the directory endpoints. Requests for chats, files, projects, project attachments, or sessions return nothing but Claude Enterprise data, and those go to the content endpoints. Both families need a Compliance Access Key with the relevant scope.